# Line-by-line commentary on a `@beta_tool` function

The Anthropic Python SDK's tool runner, reached through the `beta` namespace as `client.beta.messages.tool_runner()`, accepts functions as Claude tools. This is one such function.

```python
import json
from anthropic import beta_tool

@beta_tool
def create_calendar_event(
    title: str,
    start: str,
    end: str,
    attendees: list[str] | None = None,
    recurrence: dict | None = None,
) -> str:
    """Create a calendar event with attendees and optional recurrence.

    Args:
        title: Event title.
        start: Start time in ISO 8601 format.
        end: End time in ISO 8601 format.
        attendees: Email addresses to invite.
        recurrence: Dict with 'frequency' (daily, weekly, monthly) and 'count'.
    """
    if attendees and len(attendees) > 10:
        raise ValueError("Too many attendees (max 10)")
    return json.dumps({"event_id": "evt_123", "status": "created", "title": title})
```

**The decorator.** `@beta_tool` makes the function runnable as a tool and derives its input schema from the signature. It takes the place of a hand-built dict of `name`, `description` and `input_schema`, and the function is listed directly, as in `tools=[create_calendar_event]`.

**The parameters.** `title`, `start` and `end` are strings with no default. `attendees` is a list of strings and `recurrence` a dict, both defaulting to `None`.

**The docstring.** One line describes the tool, and the `Args:` part has an entry for each of the five parameters.

**The `raise`.** A hand-written agent raises this very exception in its tool dispatcher, but there the loop must catch it and set `is_error` on the `tool_result`. Under the runner, the wrapping is done internally and the function needs no `try`.

**The `return`.** The annotation is `-> str`, and the dict is serialized with `json.dumps`.

**What is absent.** No application code calls the API repeatedly, checks `stop_reason`, appends results or tracks the conversation. The runner does those jobs, all of which a `client.messages.create` loop would have to spell out.